**Debug output that ignores the filter**

An MCP server fails to appear when Rosa, a tooling developer, launches Claude Code. She asks for diagnostics on two categories only, typing the category list after a space, and gets unfiltered output instead.

The `--debug` flag enables debug mode in Claude Code and accepts an optional category filter, but the filter binds only in the `=` form. A space-separated filter still turns on debug mode, just without any filtering, which explains what Rosa saw. The working command joins flag and value with an equals sign:

```bash
claude --debug='mcp,startup'
```

Categories in the filter are separated by commas. A category can also be written with a leading `!`, as in this form:

```bash
claude --debug='!mcp'
```

With the first command, Rosa's debug output is filtered to the `mcp` and `startup` categories she cares about.